**Telling the user a turn finished, from a Claude Code mod**

The goal is a readable alert at the end of each uninterrupted main-conversation turn. A terminal notification is tried first. When it isn't sent, is rejected, or goes through the textless `terminal_bell` channel, `$.ui.toast` takes over. The event is passed on immediately because the user's `Notification` hooks run ahead of the notification and can take a while. All of it lives in a `turn.complete` hook:

```javascript
on('turn.complete', ($, e, next) => {
  const isMainTurn = e.agentId === undefined && !e.isAborted
  const fallBack = () => $.ui.toast('Turn finished')
  if (isMainTurn) {
    $.ui.notify('Turn finished').then(sent => {
      const hasText = sent.isSent && sent.channel !== 'terminal_bell'
      if (!hasText) fallBack()
    }, fallBack)
  }
  return next(e)
})
```